**Popcorn plugin for Claude: one call at a time, in my own language only?**

No on both counts, going by Popcorn's listing in the Claude marketplace. Popcorn is the plugin that connects your phone number to Claude, and the listing says it "can call in another language, timezone, or schedule multiple calls at once." Its sample prompts show each case. One asks Claude to call Sky Tours in Rio and speak Portuguese, another asks for a call to a camera shop in Tokyo when it opens, and a third covers three restaurants in a single request. You approve the plan before your Popcorn Assistant makes the call.